The network team at a furniture manufacturer blocks traffic by default and sends web requests through a forward proxy. A developer connecting the factory-scheduling MCP server to claude.ai has to file a ticket listing what to open.

For an MCP tunnel in Claude Enterprise deployed with Docker Compose, the firewall must allow DNS and outbound connections on TCP 443 to the required hostnames.

Because this network has a forward proxy, the developer sets up the forward proxy first. That step can be skipped if it is already done for this install, or when following the Add a host procedure, which copies the first host's files.

One more item belongs to a claude.ai Owner. If the organization has an IP allowlist, an Owner must add the egress address of the deployment or of its forward proxy.